A staff engineer faces a review queue that has doubled since her colleagues started generating code with AI. She cannot read every line and needs to decide which changes deserve a person's attention.

At Code w/ Claude SF 2026, Fiona Fung, Director of Engineering for Claude Code and Claude Cowork, described her team's "trust but verify" norm. The Claude Code team used Code Review heavily, she said. Claude handled style and linting, pull request (PR) feedback requests, catching bugs and fixing them before a full commit, and adding tests. Humans reviewed where expertise matters. Fung always wanted her legal partner involved in risk tolerance for legal review. For trust boundaries and security-sensitive code, she wanted the domain experts. Product managers and designers needed to be involved for product sense and taste. This replaced the earlier norm in which humans reviewed everything.